Cottages, a Claude marketplace plugin for finding UK holiday cottages, says in its listing that it offers clear pricing and verified reviews. The listing describes coverage of both coast and countryside, with properties ranging "from romantic hideaways to big family stays". It also states that users can discover real availability, compare their favourites and book, all in one place.